Can a record of a request remain somewhere even when the Claude feature that made it is eligible for zero data retention? It can when the request goes to an outside website. If Claude retrieves `https://example.com/article`, the site's publisher might keep request data, for instance that URL and the request metadata, according to policies it sets itself. This caveat sits alongside zero data retention eligibility, which has its own restrictions for Covered Models. The feature it concerns is the web fetch tool, `web_fetch`.